**Show tips on pull requests**, on by default in Claude Code Review, makes Claude post a short explanatory comment when no review starts. In a repository set to Manual, the tip explains how to request a review with a comment. On a pull request from a fork, it says a maintainer can request the review. If a bot comments `@claude review`, or someone without write access comments it on another person's pull request, the tip states who can request one. If the GitHub organization isn't linked to the Claude organization, it says reviews are paused and how to link it.